Testing is the last group of the Quality Checklist in the Python MCP guide of Anthropic's mcp-builder skill, and it has four items. The server must run successfully with the command below. All imports must resolve correctly. Sample tool calls must work as expected, and error scenarios must be handled gracefully.

```
python your_server.py --help
```